A product manager at a logistics software company is drafting next year's plan and wants to know where the Model Context Protocol (MCP) is heading before she promises features to customers. The place to look is the MCP roadmap at modelcontextprotocol.io/development/roadmap. In the version last updated 2026-11-16, the Core Maintainers lay out their vision for the coming six to twelve months: the priority areas, the strategic goals, and the deliverables expected from Working Groups and Interest Groups.

She should read it as current thinking rather than firm commitments. Priorities may shift, an item may be delivered differently than described or be deferred, and work that the roadmap never lists may still ship in the release. A customer promise tied to one listed item therefore carries the risk that the item changes or slips.